A freight broker's Java service asks an agent to collect shipping quotes. Its configuration file already stores the carrier's address as `https://api.example.com/v2/rates`, and the developer plans to reuse that string when telling the sandbox where it may connect.

That string is the wrong shape. Claude Managed Agents (beta) restricts a `limited` cloud environment to the entries in `allowed_hosts`, and each entry is either a bare hostname or a wildcard pattern such as `*.example.com`. The URL scheme, any port and the path are all left out, so the right entry here is `api.example.com`.

The field's spelling depends on the SDK. Java and PHP call it `allowedHosts`, while C# and Go call it `AllowedHosts`. The Python SDK version looks like this:

```python
environment = client.beta.environments.create(
    name="freight-quotes",
    config={
        "type": "cloud",
        "networking": {"type": "limited", "allowed_hosts": ["api.example.com"]},
    },
)
```